Every trial so far at a veterinary clinic chain has used a working agent, so nobody knows whether the MCP gateway in front of the appointment tools would turn away a bad token. The clinic's agents run on self-hosted Claude Managed Agents, where the server signs a short-lived token (a JWT) that names the calling agent.

The `./cma-server check-gateway` command covers the untested side, because it sends the gateway invalid tokens as well as valid ones. For each request it prints one line showing how the gateway answered, so the developer can see every acceptance and refusal.

The ending gives the verdict. A passing run prints a line beginning with `check-gateway: PASS` and exits with code `0`. A failing run exits with code `1` and describes the problem on a line beginning with `check-gateway:`.